Design and user experience (UX) tasks on the Base44 app builder are routed to Claude automatically, and user feedback informed that architecture. According to the Base44 team, people sharing tips in its Discord repeatedly recommended Claude for UX improvements and for starting new apps. Anthropic's case study quotes one of those users: "If I want a UX change, I use Claude."